**The `<evaluation>` XML format in the Claude Cookbook RAG judge prompt**

`<evaluation>` is the outer tag of the XML reply format requested by the LLM-as-judge prompt in the Claude Cookbook guide "Retrieval augmented generation", where Claude Sonnet 5.5 grades generated answers against correct answers. Inside it sits `<content>`, which holds two elements in a fixed order. `<explanation>` comes first and carries the judge's written explanation, and `<is_correct>` follows with the verdict, either true or false.

```xml
<evaluation>
<content>
<explanation>Your explanation here</explanation>
<is_correct>true/false</is_correct>
</content>
</evaluation>
```